Priya runs people operations at a logistics firm. Most of her drafting and analysis happens in Claude, but the numbers about her staff live in the company's HR system, and she is tired of working from exports that go stale within a week. She wants Claude to look at the current records instead.

Shapes, a plugin listed in the Claude Marketplace, is built for this. Its listing carries the line "Analyse your live people data, right in Claude." The connection is called Shapes MCP, and it links Claude directly to an organization's live HR data. Because the link goes to live data, the analysis Priya does inside Claude draws on the records as they stand in Shapes. To start, she uses the "Add to Claude" button on the Shapes listing, which opens in a new tab.